Meir Amiel, Salesforce's President and Chief Trust and Infrastructure Officer, explained in a December 18, 2026 Anthropic interview why AI safeguards are a priority now. Organizations see the generational potential of AI, he argued, so they are going to find ways to use it. "If we don't give customers a trusted path, they'll find their own," he said, and that is where mistakes can introduce real security, privacy, and compliance risks. Amiel concluded that trust has to be built in at the foundational layer and not added after the fact.